**Q: New to plugins here. How does the Marketing plugin for Claude learn what our brand is supposed to sound like?**

A: You tell it in local settings. Users of Claude's Marketing plugin configure two things there: their brand voice and their style guide. According to the plugin's listing on claude.com, doing so provides automatic enforcement of brand standards. Brand voice management is one of the five areas the plugin covers, next to content creation, campaign planning, competitive analysis and performance reporting. When you want an explicit check of a particular piece, the /brand-review command reviews content against your brand voice, style guide and messaging pillars and flags deviations by severity.